**Metadata for an assistant-created file**

For a file the assistant made through tool use, Anthropic's Compliance API reports a display name in `filename`, a MIME type in `mime_type` when one is known, a lowercase hex hash in `md5`, and a byte count in `size_bytes`. The hash is null if none was stored. The byte count is null if the file has expired or the size was not recorded. The identifier in `id` looks like `claude_gen_file_abc123`, and clients should not decode it, since its encoding may change without notice. These five fields make up one entry of `generated_files` in the Get chat messages response.